No false positives is one of four standards for an agent that validates; the others call for a specific location for every violation, clearly indicated severity and suggested fixes. The report puts the verdict first as `Validation Result: [PASS/FAIL]`, then gives a Summary, a violation count divided into Critical and Warnings, and Recommendations. Both the standards and the layout belong to the validation agent template, Pattern 3, in `system-prompt-design.md` of the plugin-dev toolkit in Anthropic's `claude-plugins-official` repository.